The brief-section-drafter skill in Anthropic's claude-for-legal repository requires any cite-check of a draft, whether run by Claude, another skill or a reviewer, to be exhaustive and not selective. It sets out two passes. The first is extraction: read the whole document, list every citation (cases, statutes, regulations, record cites and secondary authority), and report the count as "Found [N] citations." The second is checking: verify each listed citation against its source, with no sampling.